Joel Hron, CTO at Thomson Reuters, argued in Anthropic's case study that the company's Claude-powered tools offer more than speed. "We're not just providing faster information access—we're delivering a more complete and comprehensive view of all sides of an issue," he said. The case study explains that tax professionals gain multiple perspectives on complex issues, while lawyers gain deeper insights for contract negotiations and legal strategy.